**I keep five terminal tabs of Claude Code open and lose track of which is which. Is there any way to label them, ideally so I can find them again tomorrow?**

Give each session a display name at launch with `--name`, or `-n` for short. Claude Code shows the name in the terminal title and in `/resume`. To come back to a named session later, pass the name to `--resume`:

```bash
claude -n "my-feature-work"
claude --resume my-feature-work
```

If a session is already running, use the `/rename` command inside it. That changes the name mid-session and also displays it on the prompt bar.